**An Elicitation hook with no output**

A Claude Code Elicitation hook, which runs when an MCP server requests user input mid-task, does not have to answer. If it prints no output and exits with code 0, the request is left to the user. Claude Code then shows its interactive dialog, and the MCP server receives whatever answer the user gives there. A script can therefore handle the requests it recognizes and stay silent for all others.